Doppel's investigation agent, then running on Claude Sonnet, was tested in June on a suspicious subdomain with zero detections that every scanner read as an error page. It tried a fabricated subdomain, saw it resolve to the same IP address and identified wildcard DNS, which the attacker used to create a separate lure for each victim. It flagged the "410 Gone" page as a decoy because content was still loading. Anthropic's case study says the agent mapped a dozen lures aimed at employees of specific companies and identified the single abuse report that would take them all down.